**Q: My workspace is already linked to a customer. My plan for enabling Enterprise Frontier Safeguards: attach their bucket today, then turn off Anthropic Human Review tomorrow. Any problem?**

Change the plan so both happen together. To turn on Enterprise Frontier Safeguards (EFS) in a workspace already tied to a customer's user profile, you send one Claude Admin API request that attaches the bucket and turns off Anthropic Human Review.

Two conditions apply. The credential you use must be able to attach storage. The workspace also must not be on Legacy zero data retention (Legacy ZDR); if it is, EFS can't be turned on there, and you need to create a new linked workspace and move the customer's traffic to it.